The Claude Opus 5 system card is a document on Anthropic's website, located at https://www.anthropic.com/claude-opus-5-system-card. It covers two subjects for this model: the safety evaluations and the deployment decisions. The card is specific to Claude Opus 5, the legacy model with the Claude API model ID `claude-opus-5`, and its address is on anthropic.com, not on platform.claude.com.